# The deck-refresh Skill: Scope and Structure

The deck-refresh skill belongs to the pitch-agent plugin in Anthropic's anthropics/financial-services repository on GitHub. It is a set of written instructions that tells Claude how to put new numbers into a presentation that already exists. Quarterly refreshes, earnings updates, comp rolls and rebased market data all fall within its scope, and it is meant for requests such as "update the deck with Q4 numbers", "refresh the comps", "roll this forward" or "swap in the new earnings". The slides are kept and the figures on them change.

Before any work begins, Claude is told to establish where it is running. In the PowerPoint add-in the deck is open live, so text runs, table cells and chart data are edited directly. In chat the deck arrives as an uploaded file, so the affected slides are regenerated with the new values, every other element is preserved, and the result is written back. The mechanism differs between the two, while the intent does not.

The work then moves through four phases:

1. Get the data.
2. Read everything and find everything.
3. Present the plan and get approval.
4. Execute, preserve and report.

The third phase is an approval gate, and no edit is to be made until the user has seen the plan.

Rebuilding slides is outside the skill's scope. New figures sometimes contradict a slide's story, as when the text says "margins compressed" but margins went up. The instruction in that case is to flag the slide and leave the wording alone. Style follows the same logic: when the deck writes `$MM` and the user's mapping of old values to new ones writes `$M`, Claude is to match the deck.